Two pages in a quality lead's Claude account have ended up with an identical title, and she wants to know which one the next run will refresh. The Claude for Manufacturing plugin's live-dashboard rules settle the tie without asking her.

When two artifacts carry the exact dashboard title, the skill uses the one named by the stored URL, the link kept on the `## Dashboards` line of the Open work page. If no URL is stored, it picks the most recently updated artifact and names both URLs in the run output. The reasoning is that an unattended run cannot ask which one is right, so it states which it used. With both links printed, she can see the duplicate and check the choice afterward.